**Our Ruby wrapper sends everything through `client.messages.create` and forwards a `betas:` array when a caller supplies one. Is that design sound?**

It isn't, because the Anthropic Ruby SDK accepts `betas:` only on `client.beta` methods. The non-beta path, which includes `client.messages.create`, is not a valid place for it. `betas:` is the list of beta names that a Claude API request opts into, such as `"task-budgets-2026-03-13"` for task budgets. Have the wrapper choose the path: calls with betas go to `client.beta.messages.create`, and the others can stay where they are.

```ruby
if betas.empty?
  client.messages.create(**params)
else
  client.beta.messages.create(**params, betas: betas)
end
```